Issue reference links are a feature of Claude Code interactive sessions. When Claude mentions an issue in the form `owner/repo#123`, Claude Code turns that text into a link, and clicking it opens the issue. The feature depends on the terminal: the reference is clickable as long as the terminal supports hyperlinks. The link's address is built from the host of your own repository's git remote, and some hosts, such as bitbucket.org, get no link.